Claude Academy's lesson "AI in career planning," from the AI Fluency for Students course, names three things AI excels at in career work: research, brainstorming and practice. It attaches a limit to that strength. The student must be the one who drives the strategy, using an AI such as Claude for those three activities without handing it the overall direction.